**Q: I picture payroll-prep (Anthropic's Small Business plugin) listing all the missed punches, then all the overtime, with one "approve all" at the bottom. Is that how it goes?**

No. The skill tells Claude to group flags by person rather than by flag type, because an owner thinks "what is going on with Marcus," not "show me all the missed punches." People are ordered by the size of the open question: unknown hours come first, then large dollar variances, then everything else. There is no single approval either. Claude is told to ask about each flag separately and record the answer, since batching them into one confirmation leads the owner to skim and defeats the purpose.